**Runtime tests pass, but nobody ran the compiler**

A car-rental firm checks dependency updates for its damage-report summarizer by running integration tests that send real requests to Claude. The team lead reasons that a bump in the middle version number can never require code edits, so the update pipeline skips the type check.

That pipeline has a gap for the Anthropic TypeScript SDK. `@anthropic-ai/sdk` generally follows SemVer (semantic versioning) conventions, with stated exceptions. One exception lets a minor release carry a backward-incompatible change when it affects static types only and does not break runtime behavior. Tests that execute requests would not notice such a change, while code annotated with the SDK's types could need an edit:

```typescript
const params: Anthropic.MessageCreateParams = {
  max_tokens: 1024,
  messages: [{ role: "user", content: "Summarize this damage report" }],
  model: "claude-opus-5-6"
};
const message: Anthropic.Message = await client.messages.create(params);
```

The team adds a type check to every minor upgrade.